**Q: Does attaching a customer's bucket only affect that customer, or could it touch the rest of our EFS storage?**

It can reach further than that one customer. In Enterprise Frontier Safeguards (EFS) on Claude Platform, the attach can affect whether Transcripts and Safety Cases arrive in your organization's buckets, and that includes your own bucket.

For that reason, during the EFS beta, talk to your Anthropic account team before you attach a customer's bucket or register their key. There is one more step to take before connecting: review what your customer can see. Do both before you start the connection in the Claude Console or through the Admin API.